Mr. Adeyemi, a secondary school history teacher, chats with Claude most days about lesson ideas. A colleague suggested he try Claude Cowork for building a full term's unit, and he hesitated because he pictured a second, different assistant sitting alongside the one he already talks to.

He has the wrong picture. According to the Claude Help Center, Claude Cowork and chat are one Claude. Cowork is described as a way to collaborate with Claude on shared workspaces and long-running tasks, which suits a term-long unit, and taking it up does not mean switching to a separate assistant. To see how the two relate, he can read the Help Center article "Claude Cowork and chat are one Claude," then "Get started with Claude Cowork."